Writing an onboarding sheet for new hires at a charging operator, a trainer wants a complete inventory of what comes with the Claude add-on the team uses for its chargers. That add-on is the Monta plugin in the Claude marketplace. Besides its Monta API connector, it contains four skills and six commands. The skills are `monta-api`, `monta-charger-troubleshooting`, `monta-charging-operations` and `setup`; each one's description says when it should be used, such as a question about a failing charger or the installation of the plugin. The commands, each starting with a slash, are these:

```
/charge-point
/charge-points
/charger-report
/charges
/diagnose
/help
```

On the sheet, she points newcomers to `/help` first, since it shows what the Monta plugin can do, grouped by area, with example prompts.